**Letting a request through when a thinking block is stale**

Q: Occasionally our app has to change an earlier message in a Claude Sonnet 5.5 conversation, and the replayed thinking block then no longer matches. Is rejection the only possible outcome, or can the Claude API carry on?

A: It can carry on if you choose `"drop_block"`. A Claude Sonnet 5.5 thinking block is bound to its prefix (system prompt, `tools` array, earlier messages), and it goes stale when that prefix changes. Send the `thinking-binding-controls-2026-08-01` beta header and set `thinking.block_binding.prefix_mismatch_behavior` to `"drop_block"`. The API then removes the stale block instead of refusing the request, and it reports the removal in `input_transformations`. In Python, the `thinking` argument to `client.beta.messages.create` looks like this:

```python
{"type": "adaptive", "display": "summarized",
 "block_binding": {"prefix_mismatch_behavior": "drop_block"}}
```

The cost is that Claude Sonnet 5.5 continues without the reasoning in the dropped block.